**Getting a deeper critique of a complex recommendation**

When a case recommendation is complex and the learner wants a detailed review, more nuanced suggestions and a closer examination of the reasoning are available by giving Claude longer to think. The order matters: the learner makes the change first and sends the review request afterward. The control to adjust is Claude's thinking settings.